# Comparison: the two authentication secrets for the Claude Code Action

When authentication for the Claude Code Action is stored as a GitHub repository secret, the setup guide in `anthropics/claude-code-action` says to choose one of two options: an API key or an OAuth token.

| | API key | OAuth token |
|---|---|---|
| Secret name | `ANTHROPIC_API_KEY` | `CLAUDE_CODE_OAUTH_TOKEN` |
| Value | An Anthropic API key, starting with `sk-ant-` | A Claude Code OAuth token |
| Workflow reference | `${{ secrets.ANTHROPIC_API_KEY }}` | `${{ secrets.CLAUDE_CODE_OAUTH_TOKEN }}` |

Pro and Max users can produce the OAuth token on their own machine by running:

```
claude setup-token
```

**What is the same for both**

The two secrets are created through the same screens. From the repository's Settings, click "Secrets and variables" → "Actions" and then "New repository secret". Type the secret name from the table, paste the key or token as the value, and finish with "Add secret".

The guide's authentication practices also cover both credentials equally. A workflow should always refer to the credential through the `secrets` expression shown in the table's last row. Neither an API key nor a token should ever be committed to version control, and both kinds should be rotated regularly. For organization-wide access, the guide recommends environment secrets.

**How to tell them apart**

The secret name should match the kind of value. An Anthropic API key, recognizable by its `sk-ant-` prefix, goes in `ANTHROPIC_API_KEY`. A token generated by `claude setup-token` goes in `CLAUDE_CODE_OAUTH_TOKEN`.